`ZVA_KB_ID` is the environment variable for the knowledge base (KB) ID used in custom API sync with Zoom Virtual Agent. The virtual-agent skill of the partner-built Zoom plugin, in Anthropic's knowledge-work-plugins repository, lists it in the Knowledge Base API Automation group, alongside the Server-to-Server OAuth variables. Its value is found in the Knowledge Base settings in Zoom's AI Management.